Shell and file tools in Anthropic's internal defect-search benchmark came from the benchmark itself. Every agent in that test, which ran on Claude Managed Agents and searched source code from 14 public Python packages for planted defects, used those tools inside an isolated virtual machine. The evaluation prepared the machine in two ways before any agent started: it removed installed copies of the packages that made up the corpus, and it checked that no connection from the machine succeeded.